# Change request review: "Revoke CA B on the MCP tunnel"

**Request.** A team tried to move its Claude Enterprise MCP tunnel from certificate authority (CA) A to CA B, then went back to A. It asks an Owner to revoke B. The evidence is one fingerprint, printed on the first Docker Compose host, which matches A.

**Decision: returned for more evidence.** Revocation takes effect at once. Any install still using a revoked CA fails its requests immediately, until an Owner adds the CA again or the team replaces it. A CA is revoked only after it is shown that no install uses it.

**Gap 1: the inventory is partial.** The tunnel also has a Helm install and a stopped Compose install that shares a host with a running one. Both need a printed CA fingerprint. Use the Helm install's own name and cluster context, and the stopped install's own deployment directory. The added Compose host uses its first host's CA.

**Gap 2: the rollback may be incomplete.** The proxy on the added host might still serve a certificate from B. While that is possible, B's fingerprint belongs on the in-use list. Alternatively, finish going back to A on each host first.

**What the Owner does on resubmission.** Once no replacement is under way and the required tool call tests pass on A, the Owner compares the list with the CAs under **Certificates** that aren't revoked. If B is missing from the list, it is revoked. If both are listed, nothing is. To make room in that case, remove a cluster or host whose CA no other install shares, or contact the Anthropic account team when none fits or the tunnel has one install.

Research preview tunnels follow this process only on release 3.0.0 or later.